**Questions to ask before adopting TestChimp MCP**

A team weighing TestChimp MCP, the TestChimp entry in the Claude marketplace, can settle several questions from what its listing states.

**What does it read?** It connects to the team's TestChimp project and reads coverage signals from it. These include scenario coverage, API contract coverage and TrueCoverage, a signal drawn from real user behaviour. The listing describes the result as a full QA workflow for the repo, available to Claude.

**Do people see what agents change?** Tests that an agent has patched get flagged for human review.

**How is a release judged?** TestChimp MCP checks whether a release is ready by looking at verified tests and open issues.

**Are API keys needed?** There are none to copy. Sign-in goes through OAuth, and the user chooses the project on the consent page.

**Is there a companion plugin?** Yes. The listing says TestChimp MCP works best with the TestChimp Claude Code plugin.

**Where is the data hosted?** In the US, per the listing.

**Are there tools for environments and configuration?** The tool list has `get-ephemeral-environment-status` and `destroy-ephemeral-environment` for ephemeral environments. It also has `get-eaas-config`, `get-branch-specific-endpoint-config`, `get-git-folder-mapping` and `get-bunnyshell-workflow-job-logs`.